# Decision guide: when Get Chat Project Usage fits the question

A developer who wants chat analytics for an organization from the Claude API can check three things before calling `GET /v1/organizations/analytics/apps/chat/projects`, the endpoint that Anthropic names Get Chat Project Usage.

**Is the question about projects?** The endpoint returns per-project activity. It suits a question such as how activity was spread across chat projects, because the project is the unit in which it reports.

**Is the period a day?** Activity is returned for a given day. A question about what happened in each project on one particular day matches the endpoint directly.

**Can the client follow pages?** Get Chat Project Usage uses cursor-based pagination. Under this approach, results arrive in pages, and a cursor, which is a marker of position in the result set, lets the client pick up after the page that it has already read. Code that calls the endpoint should be written to move through pages by cursor and should not assume that one response holds everything.

One further point concerns status. Anthropic's documentation places this endpoint under the beta organization analytics API, on a page titled "Projects" at platform.claude.com. When the question is per project, the period is one day and the client handles cursors, the request to send is:

```
GET /v1/organizations/analytics/apps/chat/projects
```